**Rotating key material: anything to update in the Claude Console?**

Attaching a key to a workspace is permanent, I know. Does that mean rotation is off the table, or that I need to select the key again afterward?

**Answer:** Rotation is supported, and you change nothing in the Claude Console. A customer-managed key (CMEK) lives in your own key management service, such as Google Cloud KMS, and you can rotate the key material within that same key while it stays attached to the workspace. Permanence rules out detaching the key or swapping it for a different one. On Claude Platform, a different key requires a new workspace. Customer-managed keys are available through Enterprise Frontier Safeguards, which is in beta, or through Enterprise Data Controls.